Marcus subscribes to Claude Max, yet he notices API charges piling up after a week of working in Claude Code. Months earlier, while testing a side project, he had set an API key as an environment variable on his laptop and forgotten about it.

That variable explains the bill. When an `ANTHROPIC_API_KEY` environment variable is set on the system, Claude Code authenticates with that API key rather than with the user's Claude subscription. His sessions were therefore charged as API usage instead of drawing on the usage included in his Max plan.

The same behavior applies to Pro, Max, Ultra, Team, and Enterprise subscriptions alike. Anyone who expects Claude Code to run on their plan's included usage should check whether `ANTHROPIC_API_KEY` is set on their machine, since its presence takes priority over the subscription.